Promoting the DevOps lead to Owner was the workaround at an apartment-intercom software company, simply so he could sign off on security review items. That also let him switch the review page off, which nobody intended.

A custom role with **Can manage** is narrower. On the Roles settings page in claude.ai, set the **Security posture** row on the role's **Admin permissions** tab to **Can manage** and assign the role to his group. His role type on the Members page must be **Custom**. The row is not available on a HIPAA-ready Enterprise plan.

He can then see the Security posture page, attest on it, and clear attestations, but he cannot turn it off and on. He also reads every comment an Owner sees and can replace or delete comments, including those other members saved. Clearing an attestation deletes its comment for good.